Tying a message to a user profile on the Claude API takes an id and one setter in Java. The id comes from the user profiles service of the Anthropic Java SDK, whose calls are these:

```java
client.userProfiles().create(...)
client.userProfiles().retrieve(id)
client.userProfiles().list()
```

With the returned id in hand, call `.userProfileId(id)` on `MessageCreateParams` from `com.anthropic.models.messages`, the non-beta version of that class.